Ahmed manages paid advertising for a dental supply distributor and can't tell whether his email and search returns are strong for his industry. His habit is to skim a few blog posts and guess at an average.

Claude's Research feature suits this kind of competitive benchmarking. Research works differently from a simple search: Claude digs deeply across all of Ahmed's connected tools as well as online sources. He uses Research to ask for industry benchmarks for his channels and a comparison with his own campaign performance. The process takes a few minutes, so he shouldn't expect an instant reply. What comes back is a thorough report with citations, and he can follow those citations to verify each benchmark before quoting it to his sales director.